# Choosing how to observe a Claude Managed Agents session

Claude Managed Agents is in beta on both the Claude API and Claude Platform on AWS, under the beta header `managed-agents-2026-04-01`. A session is a stateful resource that holds an agent's work, and the right way to look into one depends on the question you are asking.

**"What did the agent do?"** Open the session viewer in the Claude Console, which needs no code. Only Developers and Admins can reach it. Start at the Sessions page, `platform.claude.com/sessions`, where every session in the workspace appears with its status, agent, token usage, cost, creator and creation time, and select the one you want.

**"Can I start from a shell?"** Run `ant beta:sessions connect`. This `ant` CLI command can open that same viewer, or it can follow the session in your terminal.

**"What did the work consume?"** Read the `usage` field on the session object, named `Usage` in the C# and Go SDKs. Its figures are cumulative: `input_tokens`, `output_tokens`, `cache_read_input_tokens`, `cache_creation`, `list_cost`, `active_seconds` and `server_tool_use`. To get the latest totals, fetch the session once it has gone idle.

**"How do I see this in our monitoring stack?"** Set up OpenTelemetry tracing, which makes the session's turns, model requests and tool uses visible in your observability platform.

| Need | Choice |
| --- | --- |
| Inspect behavior with no code | Console session viewer |
| Watch from a terminal | `ant beta:sessions connect` |
| Tokens, active time, list cost | Session `usage` |
| Traces in your own platform | OpenTelemetry tracing |